**List API keys versus look up one key in the Claude API. What are the paths?**

List API Keys and Retrieve API Key (Admin API) are both GET requests under `/v1/organizations/api_keys`:

```
GET /v1/organizations/api_keys
GET /v1/organizations/api_keys/{api_key_id}
```

The shorter path lists API keys. Adding `{api_key_id}` gives you the retrieve endpoint, which returns information about a single API key in your organization, looked up by its ID. That retrieve endpoint is part of the Admin API and requires an Admin API key, and it never returns the key's secret value.